An unencrypted zip file is what carries your Claude Desktop data from an old computer to a new one on Claude for Government, so treat it as private. Transfer it by a method your organization permits, and remove all copies when you no longer need them. Read the final screen when you create it, since that screen reports anything left out. You make the file on the old computer from **Settings > Import & export** by selecting **Export**, confirming with **Export** in the dialog, and picking a save location.